**Getting Claude API credits from a subscription**

A subscriber who wants the API credits included with a plan has one step to take: linking a Claude Console organization to that plan. The credits are monthly, they are for the Claude API, and they are part of the Claude Max and Claude Team plans. A Max subscriber who also has a Console account for API access, for instance, claims the credits by making this link.